A DevOps engineer edits her Claude Code `PermissionRequest` hook, a shell command that answers permission requests, so that its `setMode` entry switches the session to `bypassPermissions` after a plan is approved. The mode doesn't take effect.

A hook can apply `bypassPermissions` only if bypass mode was already available when the session started. That means launching with `--dangerously-skip-permissions`, `--permission-mode bypassPermissions`, or `--allow-dangerously-skip-permissions`, or having `permissions.defaultMode: "bypassPermissions"` in user settings, `--settings`, or managed settings. She had started with none of these.

Two other conditions block the switch, and she checks them too: `permissions.disableBypassPermissionsMode` may have disabled bypass mode, or the session may have started in restricted mode. Claude Code also never saves `bypassPermissions` from a hook's `setMode` as `defaultMode`.